`auto_paging_each` is the Ruby SDK iterator that walks every page of a Claude Managed Agents event listing. Chained onto `client.beta.sessions.events.list(session.id)`, it yields the session's events one at a time, so the code needs no paging logic of its own. This pairing is how a Ruby client polls a session instead of streaming it:

```ruby
client.beta.sessions.events.list(session.id).auto_paging_each do |event|
  puts "#{event.type}: #{event.id}"
end
```

Each event's `type` is a Symbol, so a comparison uses `:"agent.message"` and not the string `"agent.message"`. The methods sit under the SDK's `client.beta` namespace.